**AWS is AWS, right? Bedrock lists Mythos 5.1 for fallback credit, so Claude Platform on AWS should too.**

*Trying to confirm before I write the retry code.*

The two lists differ, and Claude Platform on AWS includes no Claude Mythos models for this feature. Fallback credit, which reduces what you pay to retry a refused Messages API request on another model, is in beta on Claude Platform on AWS for eight models: Claude Fable 5.2, Claude Fable 5.1, Claude Fable 5, Claude Opus 5.6, Claude Opus 5.5, Claude Opus 5, Claude Sonnet 5.6, and Claude Sonnet 5.5. Claude Mythos 5.1 appears on the Amazon Bedrock list, which is separate. To use the feature, send the `fallback-credit-2026-07-01` beta on the first request and on the retry.